# Troubleshooting approvals in a Managed Agents TypeScript client

These entries concern tool calls that pause for approval in Claude Managed Agents (beta). The fixes come from Anthropic's reference custom tool loop, which requires `@anthropic-ai/sdk` 1.19.0 or later, the first version with permission policies on custom tools.

**A paused call stays paused.** The call is waiting for a confirmation addressed to the ID of its tool use event:

```typescript
{
  type: "user.tool_confirmation",
  tool_use_id: call.id,
  result: approved ? "allow" : "deny"
}
```

Calls marked `ask` need this answer whether they are custom, built-in (`agent.tool_use`) or MCP calls.

**A custom tool ran on an approval that never took effect.** Check whether your handler looked at `processed_at`. A confirmation lacking that field is merely queued, and the server may still discard it. Skip such events, and let the earliest processed confirmation for a `tool_use_id` decide. Deduplicate by event `id`, but add an ID to your seen set only after `processed_at` is present.

**The client tries to execute MCP or built-in calls.** Only `agent.custom_tool_use` with `allow` is the client's to run. Resolve the value as tracked state first, `call.evaluated_permission` second. Do nothing for `deny` or closed calls, and raise an error if a custom call carries any other value.

**A prompt stays open after another client approved.** Give every pairing of step (confirm or run) and call its own task with its own `AbortController`. After each event, recompute which steps are needed and abort tasks that are no longer on the list. An allow from elsewhere then cancels the prompt, provided your prompt function stops on the signal.

**One slow prompt blocks other calls.** The same task scheme answers calls side by side. The reference loop aborts every task when it ends and exits the process if an unaborted task fails.